Google Cloud Marketplace handles billing for Claude Models on Google Cloud (Anthropic managed). Although Anthropic operates the Claude API in this offering, its charges show up on your Google Cloud bill. Charges for Claude Models on Google Cloud (Google managed) land on the Google Cloud bill as well, billed by Google Cloud as Agent Platform usage.